**How to Outline a Build Request on the Model of Anthropic's Sample Prompt**

The appendix (Chapter 08) of Anthropic's guide "Scaling agentic coding across your organization" offers a "well-structured prompt example," in which Claude Code is asked to build a user-management REST API. These steps follow its outline.

1. **Lay out the headings.** Beyond the tech stack and endpoints, the example covers the data model, security, validation, error handling, response formats, testing, additional features, project structure, deliverables, performance considerations and development standards.

2. **State what the database needs.** The example asks for PostgreSQL tables with proper indexing, constraints and relationships, and it wants migration scripts included for easy setup.

3. **Name the extra features.** Six appear in the example: configuration by environment (development, staging, production), middleware that logs requests and responses, a health check at `GET /api/health`, API versioning under `/api/v1/...`, pagination on user listing endpoints, and basic search for admin user management.

4. **List the performance concerns.** The example names database connection pooling, efficient query patterns with proper indexing, response caching where appropriate, request timeout handling and memory usage optimization.

5. **Number the deliverables.** The example's list runs to eight items:
   1. a complete Express.js application with all endpoints implemented;
   2. a PostgreSQL database schema with setup scripts;
   3. a comprehensive test suite with high coverage;
   4. API documentation as a Swagger/OpenAPI spec;
   5. a README with setup instructions and API usage examples;
   6. Docker configuration for easy deployment;
   7. example environment configuration files;
   8. a Postman collection for API testing.